**Q: Can someone sketch the pipeline from raw eval results to the hillclimb HTML report? I want to know where the boundaries are.**

Two components do the work, and one file sits between them. The adapter comes first: it reads your run directory in whatever shape that directory has and produces `state.json`, which follows the hillclimb state schema v2. The renderer comes second: it consumes that state and builds `report.html`.

`state.json` is the single handoff between them. Knowledge of your on-disk layout belongs in the adapter, and the renderer works from the state it is given. When something is missing from a report, check whether it made it into `state.json`, since that tells you which side to look at.